An agile instructor wants to show a class how work moves between several people, but she has only one laptop and no colleagues to log in. The Canopy build plan, the specification for a JIRA-like app in Anthropic's archived riv2025-long-horizon-coding-agent-demo repository, describes a feature for this called multi-user simulation. In the app as specified, she creates multiple users locally and switches between them, which simulates a team. She can assign issues to different users and then filter by assignee to show one person's workload. The plan attaches a caveat: "All users share same browser storage". The users she invents for her class are therefore a simulation kept together in one browser's storage.